A developer of an appliance-repair chatbot reuses the same long manual in every request through prompt caching. Her cost spreadsheet applies one flat discount to cached text, and its totals stop matching the bill after she switches models.

The mismatch arises because a prompt cache read is priced as a percentage of the model's base input price, and that percentage differs by Claude model:

- 2.5% on Claude Fable 5.2 and Claude Fable 5.1
- 5% on Claude Opus 5.6, Claude Opus 5.5, Claude Sonnet 5.6 and Claude Sonnet 5.5
- 10% on other models

Claude Fable 5.2 has an $8 base input price, so a million cached tokens read cost $0.20. Claude Opus 5.6 at $4 also comes to $0.20, and Claude Sonnet 5.6 at $2 comes to $0.10. Her spreadsheet needs a read rate stored per model.